CLI sign-in and Workload Identity Federation are the two credential options for Enterprise Frontier Safeguards (EFS) onboarding calls, meaning the user profile and eligibility list calls that a platform makes on Claude Platform to onboard a customer. CLI sign-in is the choice when you work on your own machine. A Workload Identity Federation token is the choice for a workload, and that token carries the `workspace:developer` scope.